**Q: Aren't pr-review-toolkit and code-review just two names for the same Claude Code plugin?**

They are two separate official plugins with different descriptions. pr-review-toolkit is best for pull request (PR) review workflows and offers specialized review agents for code, tests and types. code-review is for automated code review, and its key feature is multi-agent review with confidence scoring. Both appear under Development & Code Quality in the plugins reference of the claude-automation-recommender skill, which belongs to the claude-code-setup plugin in anthropics/claude-plugins-official. In that skill's codebase-to-plugin quick reference, the signal "PR-based workflow" points to pr-review-toolkit, so that is the one it recommends for a team working through pull requests.